A firm making circuit-design software is launching an agent on Claude Opus 4.8 that can ask another model for a plan. The developer has drafted several paragraphs urging it to ask often, assuming a capable model will otherwise go it alone.

The feature is the advisor tool, in beta on the Claude API, Claude Platform on AWS, and Claude Models on Google Cloud (Anthropic managed). The executor model does the task and consults an advisor model mid-generation. Anthropic's guidance is that Opus executors, the family that includes Claude Opus 4.8, typically call the advisor at a suitable rate with no extra prompting. The tool already carries a built-in description nudging calls near the start of complex tasks and at moments of difficulty.

The developer can launch without the draft, review transcripts, and add Anthropic's Opus checkpoint prompt only if useful consults are being skipped.